# Why Subject Expertise Anchors AI Integration in Teaching

"AI's impact and your discipline" is a lesson in the Claude Academy course on teaching AI Fluency. Its video looks at three parts of an educator's work: curriculum (what is taught), pedagogy (how it is taught), and assessment (how learning is evaluated). The lesson's starting claim is that AI affects each discipline in its own way across all three.

## Disciplinary expertise

The lesson uses the term disciplinary expertise for an understanding of a field's core values, its methods, and its ways of thinking. It treats this knowledge as essential for navigating the disruptions that AI brings. Two other kinds of expertise stand beside it, pedagogical expertise and assessment expertise, and the three together are the foundation for meaningful AI integration.

## Uneven change

Disruption, in the lesson's account, does not land evenly. One educator may find that the curriculum stays stable while assessments transform. Another may find that pedagogy evolves while the core content remains constant. Some areas change and others hold steady, and the pattern varies.

## Opportunities and problems

The video provides frameworks for analyzing these impacts and separates disruptions into two kinds. Some are opportunities to leverage, and others are problems to solve. The lesson assigns the sorting to the educator, whose expertise determines which kind a given disruption is.

## Review questions

1. Which three areas of teaching does "AI's impact and your discipline" examine? Curriculum, pedagogy, and assessment.
2. What does disciplinary expertise consist of? An understanding of the field's core values, methods, and ways of thinking.
3. What decides whether a disruption is an opportunity or a problem? The educator's expertise.